Some of Jonah's analysts install his reporting plugin for Claude Code just to have it on hand, and he would like it to stay off until they switch it on. He currently asks everyone in chat to disable it after installing.

The `defaultEnabled` field in `plugin.json` handles that. It decides whether the plugin starts enabled when the user hasn't set it in `enabledPlugins`, and it defaults to `true`.

```json
{
  "name": "report-tools",
  "defaultEnabled": false
}
```

Two limits apply. The same field in the marketplace entry overrides the manifest's value. And once a user's `enabledPlugins` entry is written, it persists across plugin updates, so shipping a new `defaultEnabled` value in a later release won't change the setting for analysts who already have an entry.